Ingrid inherited a crossword-hint service whose Claude calls were all written for API version `2023-06-01`. Her plan for reaching `2026-10-21` was to search the repository by hand and edit each call site one at a time.

Anthropic names a command as the easiest way to upgrade code from Claude API version `2023-06-01` to `2026-10-21`:

```text
/claude-api api-version
```

The upgrade as a whole has three steps. She switches to `2026-10-21`, by installing the newer SDK version or by setting the `anthropic-version` header. She updates the code for each breaking change that affects it, plus any changes the new SDK or CLI version needs. Then she tests against `2026-10-21` before releasing. Calls to Claude models numbered 4.6 or lower on Amazon Bedrock are an exception and keep their current API version.